**Q: Am I right that transaction monitoring rules differ from bank to bank? And if so, how does Parcha handle the differences?**

You're right. Anthropic's case study on Parcha uses transaction monitoring as its example: every bank needs to monitor transactions, but the criteria vary wildly. One institution flags transactions over $10,000 to certain countries, while another watches velocity patterns or merchant categories. Parcha, which supplies AI compliance tools to banks and fintechs, previously had to write custom code for each such variation. According to the case study, Parcha's system powered by the Claude Agent SDK adapts to these requirements "through configuration, not reconstruction."